"Anyone with the link" is a Who has access option for Claude artifacts on Pro, Max, Ultra, Team, and Enterprise plans. It lets whoever holds the link open the artifact, including people outside your organization and, for most artifacts, people who aren't signed in to Claude. On Team and Enterprise plans, these links stop working if an owner turns off External sharing, and they work again once it is turned back on. An artifact that an owner has allowed individually keeps its working link.